Before borrowing code from Zoom's official example projects, a consultant building a collaborative editor for a client wants to know which of them have aged and what still holds up. The Zoom plugin's zoom-apps-sdk migration guide (GitHub repository anthropics/knowledge-work-plugins) rates each Zoom Apps sample by the `@zoom/appssdk` version it uses.

The guide marks three samples as outdated. zoomapps-advancedsample-react uses 0.16.0; it works, but updating is recommended. zoomapps-customlayout-js uses ^0.16.8, and its Layers API may differ. zoomapps-texteditor-vuejs uses ^0.16.7, though its Y.js pattern is still valid. A fourth sample, zoomapps-serverless-vuejs, uses ^0.16.21 and is marked slightly outdated, with its Firebase pattern still valid.

For the editor, the consultant can still take the Y.js pattern from zoomapps-texteditor-vuejs, while keeping in mind that its SDK version is older than the v0.16.26 or later that the guide recommends.